Fatima keeps an inventory of AWS roles for an architecture firm. A colleague is retiring a Claude agent that summarized site reports, and she wants to record which role was attached to the agent itself, as opposed to the role that created it.

When an agent is archived through the beta Archive Agent endpoint of Claude Managed Agents on Amazon Bedrock (`POST /anthropic/v1/agents/{agent_id}/archive`), the response contains an `execution_identity` field. Anthropic's example shows it as an object with two keys:

```json
"execution_identity": {
  "role_arn": "arn:aws:iam::111122223333:role/ExampleAgentRole",
  "type": "aws_role"
}
```

Here `type` is `aws_role`, and `role_arn` carries the Amazon Resource Name of the role. Fatima copies `execution_identity.role_arn` into her inventory. She notes that the key names differ from those in `created_by`, which in the same example uses `arn`, `role_id` and the type `role_actor`.